**Would a regex count? I want a `pattern` in my Claude API schema that matches one patient's record number exactly.**

Yes, it counts, so leave it out. For Claude API structured outputs and for tools with `strict: true`, protected health information (PHI) is barred from the JSON schema definition, and the restriction reaches four places:

- schema property names
- `enum` values
- `const` values
- `pattern` regular expressions

A regular expression with a particular patient's record number written into it falls under the last item, and moving that number into a `const` wouldn't help. These schemas are compiled into grammars cached apart from your messages, without the same PHI protections. Patient-specific information should appear only in message content, where HIPAA safeguards protect it in a HIPAA-ready integration.